To get a copy of chats, working notes, and scheduled tasks from Claude Duet, a subscriber on Pro, Max, or Ultra can request a data export from Settings > Privacy on the web app or Claude Desktop. Those three items arrive with the exported data, but the person's files do not come along with them.